**Microsoft Ads Skills by PaidSync.ai: An Overview**

Microsoft Ads Skills by PaidSync.ai is a plugin in the Claude marketplace for working with Microsoft Advertising, also called Bing Ads. Its listing names six areas of work: account audit, search terms and negatives, UET and conversion goal check, Google Ads import check, Search campaign build and results recap.

Each area is handled by one skill, so the plugin contains six:

- `microsoft-ads-audit`
- `microsoft-campaign-build`
- `microsoft-google-import-check`
- `microsoft-results-recap`
- `microsoft-search-terms-waste`
- `microsoft-uet-conversion-check`

The plugin has two ways of getting at account information. A user can supply Microsoft Advertising reports for the skills to work from, or the skills can work live through the PaidSync connector, which comes bundled with the plugin and connects to mcp.paidsync.ai. According to the listing, the skills ask for the user's approval before any change is made.

One skill, `microsoft-ads-audit`, looks at an account as a whole. It audits a Microsoft Advertising account end to end and follows a stated order. Conversion tracking comes first. The audit then moves on to campaign structure, to bid strategy judged against conversion volume, and to budgets and lost impression share. The other five skills each take on a narrower job: planning a campaign, planning and checking an import, summarizing results, finding wasted spend, or checking conversion tracking.